A museum's digital team has an old Claude Tag setup whose descriptive text is out of date. Jonas wants to wipe that text while leaving the name and the instructions exactly as they are.

Update Bundle in Anthropic's beta organization API does this. A Bundle is a Claude Tag configuration with a name, description and instructions, and the endpoint changes any of the three. The update is partial, so a field left out is unchanged. Sending null or an empty string clears `description` or `instructions`. Jonas sends only the field he wants emptied:

```
POST /v1/organizations/claude_tag/bundles/{bundle_id}

{"description": null}
```

An empty string in place of null has the same effect. Since the name and `instructions` are absent from the request, both stay as they were.